**We show Claude's reasoning in our UI. Anything to watch when moving to Opus 4.7 or 4.8?**

*Our chat app has a panel displaying the model's thinking, and I want it to keep working after the upgrade.*

Yes, there is a silent default to handle. On Claude Opus 4.8 and Claude Opus 4.7, an app that surfaces reasoning to users opts back into thinking summarization with this setting:

```text
thinking.display: "summarized"
```

`/claude-api migrate`, the model migration subcommand of the `claude-api` skill in Claude Code, makes this change for you. It applies the opt-in when reasoning is surfaced to users, as in your thinking panel.